`/export` in Claude Code produces a rendered transcript meant for a person to read, so it is the wrong tool for a script that parses data. Four interfaces supply structured data, and you choose by what triggers the script:

- Running Claude once: `claude -p` with `--output-format json` or `stream-json`.
- Questioning an existing session: `claude -p --resume` with a session ID.
- Reacting to session events: the `transcript_path` field that hooks and status line commands receive.
- Embedding Claude in a TypeScript or Python app: the Agent SDK.